REVIEW.md in the GitHub repository anthropics/anthropic-sdk-ruby, home of the Anthropic SDK for Ruby, is a set of code review instructions. It lists the problems a reviewer should report as "Important" in addition to functional bugs, and it separately lists things a reviewer should not report. The first reportable item is a violation of the repository's `CLAUDE.md` file, and the reviewer is told to quote the rule that was broken.